**Q: Aren't projects a paid-only feature in Claude? I'm on a free account and assumed I'd have to upgrade.**

You don't need to upgrade. Projects are available to all Claude users, including those with free accounts. Free users do have a cap: they can create a maximum of five projects. Within that limit you can use project instructions, which give Claude the context and requirements for a particular project and apply only to the chats inside it. A student on a free account could, for instance, create one project for each of five courses.